**How to run the two-pass deploy of Claude apps gateway on AWS with Terraform**

The Terraform module in `examples/gateway/aws/terraform` (anthropics/claude-code repository) creates the ECR image repository but neither builds nor pushes the gateway image. Deployment therefore takes two applies with an image build between them. Run these steps from the `terraform/` directory.

**1. Initialize and lock providers.** `versions.tf` pins providers by range only, so without a committed lock file the registry serves the newest build in range. Generate a lock for all five platforms once, commit `.terraform.lock.hcl`, and remove its `.gitignore` line. The result is hash continuity across machines and CI, and provider upgrades that show up as reviewable diffs.

```bash
terraform init
terraform providers lock -platform=linux_amd64 -platform=linux_arm64 \
  -platform=darwin_amd64 -platform=darwin_arm64 -platform=windows_amd64
```

**2. Create only the repository.** Expect a `-target` warning.

```bash
terraform apply -target=aws_ecr_repository.repo
```

**3. Fetch the RDS CA bundle.** It is baked into the image as the trust anchor for the connection string's `sslmode=verify-full`. AWS rotates it, so download it when absent and keep it out of commits.

```bash
curl -fL --proto '=https' -o ../rds-global-bundle.pem \
  https://truststore.pki.rds.amazonaws.com/global/global-bundle.pem
```

**4. Log in, build and push.** The build context is `..`, the `aws/` directory, because the Dockerfile's COPY sources (`claude`, `gateway.yaml`, `rds-global-bundle.pem`) are relative to the context.

```bash
aws ecr get-login-password --region us-east-1 \
 | docker login --username AWS --password-stdin <account-id>.dkr.ecr.us-east-1.amazonaws.com
docker build --platform=linux/amd64 --provenance=false \
  -f ../Dockerfile --build-arg CLAUDE_BINARY=claude --build-arg GATEWAY_CONFIG=gateway.yaml \
  -t <account-id>.dkr.ecr.us-east-1.amazonaws.com/claude-gateway:<version> ..
docker push <account-id>.dkr.ecr.us-east-1.amazonaws.com/claude-gateway:<version>
```

**5. Apply everything.** Put the pushed tag in `image_tag` in `terraform.tfvars`, then run a plain `terraform apply` to provision the remaining resources.